**Do old agent conversations disappear by themselves?**

A developer testing a podcast show-notes generator has run dozens of trial sessions. She assumed that each transcript would vanish once its run ended, and she wants to tidy up before launch.

In Claude Managed Agents (beta), sessions are stateful resources. A session is where Claude uses its tools to carry out a task, and its transcript persists until the developer deletes it. Her trial transcripts therefore remain until she removes them.

The feature's ZDR (zero data retention) status is also worth knowing. Claude Managed Agents is not eligible for ZDR, with one exception: self-hosted Managed Agents under Legacy ZDR. For the show-notes project, the practical step is to make deletion part of her cleanup routine and to delete the test transcripts that she no longer wants.